**Q: I manage Claude Code for our team and block plugin marketplaces using `hostPattern` and `pathPattern` entries. Is there a minimum version I should insist on?**

Require at least Claude Code 2.1.119. That release, dated April 23, 2026, shipped a security fix so that `blockedMarketplaces` correctly enforces `hostPattern` and `pathPattern` entries. Don't count on those two entry types being enforced correctly on earlier versions.

`blockedMarketplaces` is a managed setting that blocks plugin marketplaces. One day before the fix, version 2.1.117 (April 22, 2026) had begun enforcing it on plugin install, update, refresh, and autoupdate. Running `claude --version` on each machine shows whether it has the 2.1.119 fix.